**Q: The stack from the mcp-tunnels plugin is running. What address does Claude use for my server, and is anything now listening publicly on my host?**

Once the mcp-tunnels container stack is running, Claude reaches the routed MCP server at a URL of this shape:

```
https://<subdomain>.<your-tunnel-domain>/<path>
```

The `<your-tunnel-domain>` part is the tunnel's domain, which you copy when you create the tunnel in the Claude Console. As for exposure, nothing is listening on a public port. The connection to Anthropic's tunnel edge is made outbound-only by the cloudflared agent, so the URL works without any inbound port being opened on your host.